**Q: I assumed Claude grabs MCP resources whenever it feels like it needs them. Is that how they work?**

No, that describes tools. In MCP (Model Context Protocol), resources are the app-controlled primitive: your application code is in charge of them. The app decides when to fetch resource data, and it also decides how that data gets used. Typically the data goes to one of two places, either into UI elements or into a conversation as added context. So if the fetch should happen when your code says so, expose the data as a resource. If you want Claude itself to decide when to call something, expose it as a tool, which is the model-controlled primitive.